**Q: Just added Adspirer Social Ads to Claude. How do I hook up my ad accounts, and how do I check later that they're still connected?**

Two commands in the Adspirer Social Ads plugin cover this. Start with:

```
/setup
```

It connects Meta Ads (Facebook and Instagram) and TikTok Ads to Adspirer, lets you choose the accounts to work on, and gives you a first look at what is running. To check afterwards, run:

```
/status
```

That command shows which Meta and TikTok ad accounts are connected and active on Adspirer Social Ads. It also reports how much of your plan's usage is left.